**The /grant-proposal-writing skill**

`/grant-proposal-writing` is the Claude for Nonprofits skill, used in Claude Cowork, for drafting a letter of inquiry or a grant proposal. Share the funder's application guidelines, one or two past proposals, and your latest outcomes report, and Claude bases the draft on those documents. Claude can make mistakes, so make sure every figure in the draft matches the document that Claude cites for it.